`_meta.ui.csp.frameDomains` declares the origins that an MCP App view embeds in Claude. On the view's `ui://` resource, the server adds one entry for each origin that it puts in an `<iframe>`. The `_meta` object goes on the content item that the `resources/read` handler returns. This example declares a single origin:

```json
{
  "_meta": {
    "ui": {
      "csp": {
        "frameDomains": ["https://editor.example.com"]
      }
    }
  }
}
```

Claude still has to allow the origin for the connector before the site loads.